Resolving a CI failure-rate alert only after metrics return to baseline is the last of seven steps in a sample triage sequence. Six steps come before it: acknowledge the alert; compare the failure rate per pipeline with the previous day; check the timeline of recent releases and merges to CI paths; pull one complete failure log from the log store and read it instead of relying on the summary; name the root cause; and apply a fix. In the example the fix is pinning the previous runner image. This sequence plays out in INC-2002, a fictional incident thread kept as a test fixture in Anthropic's oncall-kit GitHub repository.